Olumide is porting a research assistant's note-saving job from AWS to Google Cloud. His AWS request names the workspace in a header, and he can't work out where that value belongs in the new version.

The job calls Create a Memory, the Claude API endpoint that stores a text document in a memory store, sent with `anthropic-beta: agent-memory-2026-07-22`. Anthropic's example for Claude Platform on AWS passes the workspace this way:

```bash
-H "anthropic-workspace-id: $ANTHROPIC_AWS_WORKSPACE_ID"
```

The example for Google Cloud (Anthropic managed) has no `anthropic-workspace-id` header at all. Both the Google Cloud project and the workspace ID are segments of the URL:

```
https://claude.googleapis.com/v1/projects/$ANTHROPIC_GOOGLE_CLOUD_PROJECT/locations/global/workspaces/$ANTHROPIC_GOOGLE_CLOUD_WORKSPACE_ID/invoke/v1/memory_stores/$MEMORY_STORE_ID/memories
```

Following that example, Olumide drops the header and sets `$ANTHROPIC_GOOGLE_CLOUD_PROJECT` and `$ANTHROPIC_GOOGLE_CLOUD_WORKSPACE_ID`.